"What's wrong with this Lua code?" and "Find all references to this function" are requests that a developer can make in Claude Code. Asked for help with Lua in this way, Claude relies on the Lua Language Server to navigate code, detect errors and supply completions. Both prompts are the examples shown in the Claude marketplace listing for the plugin that must be installed first, Lua LSP.